A platform that offers Claude to end customers can't assume that each of them will be able to get Enterprise Frontier Safeguards (EFS) through it. Some customers qualify and others don't, so onboarding includes establishing eligibility, and the platform needs a way to serve those left without EFS. Both questions are answered by Anthropic's EFS customer eligibility rules.